Read-only access to the Claude Tag API (beta, Claude Enterprise organizations only) can apply to a whole organization. Such an organization can fetch data, but an attempted change comes back as `403` with the words "changes through the Claude Tag API are not enabled for this organization". Take the question of what can be changed to the Anthropic account team. In code, this state is identified by `claude_tag_writes_not_enabled` in the response's `error.details.error_code` field.